**Q: We have one huge reference file, and the same facts are repeated in several spots. Eval transcripts show that our Claude app still misses them. Write a fuller explanation?**

A: Don't. The content is present and unreached, so adding more of it leaves the cause in place. In a `/claude-api hillclimb` run this is a structural failure, and the remedy is to reorganize the artifact being tuned. Your description matches two of the standard moves directly: consolidate the duplicated facts into one table, and split the monolith file. The third is fixing the routing, so that the model is led to the right material. Save new content for cases where the fact is truly absent from the artifact.